An on-call engineer for a hotel booking tool notices warnings about UDP receive buffer sizes in a container's log. She assumes something is broken and drafts an incident report before checking whether requests are failing at all.

In a stack for MCP tunnels on Claude Platform (research preview), these lines come from cloudflared, the component that makes the outbound connection to the tunnel edge. Its warnings about UDP receive buffer sizes are a QUIC tuning hint. They are not an error, so the warnings alone don't justify an incident.

The distinction matters most when a tunnel really won't connect, because the warning can draw attention away from the cause. In that case she should keep reading the cloudflared logs and check the common causes: a `TUNNEL_TOKEN` that is missing, expired or copied incorrectly, or a firewall blocking outbound TCP/UDP on port 7844 to the tunnel edge.